A graduate student on Claude Pro has allowed Anthropic to use her chats to improve Claude. She pictures only her typed questions being shared, and she has also set up a preferred writing style and uses Claude for Chrome. The scope is wider than she imagines. For consumer plans such as Claude Free, Pro and Max, the chat and coding session data Anthropic may use to improve its models covers the entire related conversation. It also takes in any content, custom styles or conversation preferences, and data collected while using Claude for Chrome. So her style setup and her browser use can be part of it too. Raw content from connectors such as Google Drive is excluded, though it may be included if it is directly copied into the conversation.